**Q: Is adding Anthropic's egress ranges to our auth server's IP allowlist the only way to get OAuth working with an MCP tunnel on Claude Platform?**

No, there is a second route. OAuth flows for MCP tunnels on Claude Platform (research preview) fail when your authorization server's source-IP allowlist blocks Anthropic's back end from `/token`, `/register` and the discovery endpoints. Allowlisting Anthropic's egress ranges is one remedy.

The alternative splits the traffic by caller. Backend-to-backend calls (`/token`, `/register` and the discovery documents) travel through the tunnel. The browser-facing `/authorize` endpoint stays on your existing public hostname, which your allowlist already includes, and the user's browser requests it there. Setting this up takes a proxy route for the authorization server, split-endpoint discovery metadata, and an MCP server that names the tunnel hostname as its authorization server.